A procurement lead receives a vendor's marked-up master agreement and needs to know which of the dozens of revisions are cosmetic and which are unacceptable. Such revisions from the other party are counterparty redlines, and Claude for Word, Anthropic's add-in for Microsoft Word on Pro, Max, Team, and Enterprise plans, can summarize them and flag those worth pushing back on. With the file open in Word, the lead asks: "What did the counterparty change, and which revisions are dealbreakers?"

One warning applies directly. Claude for Word should be used only with trusted documents, because counterparty files can contain hidden instructions in text, comments, tracked changes, headers, or footers that manipulate the add-in. When Claude proposes a risky operation, it asks for confirmation first, and the lead should review that confirmation carefully. The answer doesn't replace legal judgment.